**Choosing how deep a Claude Code rule matches**

To target only the markdown files at the top of a rule's base directory, the folder its patterns are relative to, write `/*.md` with a leading slash. Dropping the slash gives `*.md`, which catches `.md` files at any depth, just as `**/*.ts` does for `.ts` files. Covering everything below `src/` takes `src/**/*`. For `.tsx` files sitting directly in `src/components/`, with subfolders left out, use `src/components/*.tsx`. All of these globs go in the `paths` frontmatter field of a Claude Code rule in `.claude/rules/`.